Two organizations are the arrangement on Claude Platform for a company that holds a Business Associate Agreement (BAA), has no Legacy Zero Data Retention, and wants EFS alongside workloads involving protected health information (PHI). One organization has HIPAA readiness turned on and handles the PHI. The other contains no PHI in any of its workspaces, and that is where Enterprise Frontier Safeguards (EFS, in beta) runs.